**Q: Am I right that a sourcing event in Claude for Manufacturing stays open after the bid due date passes, until I close it myself?**

Yes. The supplier-quote-request skill has a rule called "never close on silence": the event stays open until the buyer closes it or records a decision. A quiet supplier does not end it, a passed due date does not end it, and most of the bids arriving does not end it either. While it is open, each run states how many suppliers responded out of how many were sent the request, with both numbers computed, and names the suppliers who have not responded.